**Q: The Cyber Verification Program retains data. Is there a way to keep that data in our own cloud, and can we sign up yet?**

The option to look at is Enterprise Frontier Safeguards (EFS). Anthropic's Cyber Verification Program requires data retention for enrolled users, and once EFS is generally available, eligible organizations can store data in cloud infrastructure they control. Signing up is already possible, and the route depends on who you are. Companies can apply for EFS now using the form in the Verification Portal at portal.anthropic.com/programs/efs-application. Individuals use a different form, at claude.com/form/enterprise-frontier-safeguards, to register their interest.